The cold-start-interview skill of the ai-governance-legal plugin, in Anthropic's claude-for-legal repository, has a path for users who say "I have nothing," meaning no seed documents such as an AI policy, a prior impact assessment or vendor agreements. In that case Claude is told to set up a baseline practice profile, the plugin's record of how the team works, from the interview answers. It flags every part of the profile that rests on what the user said rather than on a reviewed document, and it tells the user that those parts are the ones to check hardest.